# Design note: lifecycle and workspace controls in Claude Desktop v1.46388.1

Claude Desktop v1.46388.1, released on 2026-09-04, changed managed configuration in two areas. Managed configuration has flat MDM key names for plist or registry deployment and a nested JSON format for local files and for configuration served from a bootstrap URL.

## The `lifecycle` object

The release added `configRecheckIntervalMinutes`, an integer that sets the configuration re-check interval. Its nested form is `lifecycle.configRecheckIntervalMinutes`.

`relaunchEnforcementHours` moved next to it in the nested served format, from `bootstrap.relaunchEnforcementHours` to `lifecycle.relaunchEnforcementHours`. The move was breaking in both directions: v1.46388.1 no longer read the `bootstrap` path, and earlier releases do not recognize the `lifecycle` path. Served configurations have to move the value under `lifecycle`. The MDM / flat name `relaunchEnforcementHours` stayed as it was.

Two further changes applied to that key. Device management became able to set it, alongside served configuration. Its default, used when nothing sets it, rose from 1 hour to 24 hours.

## Workspace restrictions

Two booleans arrived under `workspace`, with JSON names identical to their MDM names. `disableBypassPermissionsMode` disables bypass permissions mode, and `blockReadsOutsideWorkingDirectories` blocks reads outside working directories.

```json
{
  "lifecycle": {
    "relaunchEnforcementHours": "<integer>",
    "configRecheckIntervalMinutes": "<integer>"
  },
  "workspace": {
    "disableBypassPermissionsMode": "<boolean>",
    "blockReadsOutsideWorkingDirectories": "<boolean>"
  }
}
```